**Payees, addresses and URLs in risky tool calls**

Payees, addresses and URLs are values that a Claude Platform application should not use directly from Claude's tool call when the step is risky. Two designs avoid this. In one, the tool accepts an ID and your code resolves it to the value from your own records. In the other, your code checks the value that Claude supplied against a list that the application keeps. The guidance applies to agents with async tools, whose delayed results are easier to fake through prompt injection.